How does a Java application balance what a Claude API request costs with how good the answer is? It pairs two settings in the same request. One lets Claude judge dynamically when thinking is needed and how much, and the other selects an effort level from `LOW` through `MAX`. In SDK terms the pair is adaptive thinking, set with `ThinkingConfigAdaptive`, and effort, set inside `OutputConfig`. Add both lines to a single `MessageCreateParams` builder chain:

```java
.thinking(ThinkingConfigAdaptive.builder().build())
.outputConfig(OutputConfig.builder().effort(OutputConfig.Effort.HIGH).build())
```